A price built on dimensions read from text, with no tolerance taken from a drawing, can only be a rough order of magnitude (ROM) and never a firm quote. Both the internal and the customer documents state this, each in its own wording. Any of three conditions triggers the treatment: `geometry_path` is `A` on the intake form line, `geometry_path` is `A` on the geometry estimate, or that estimate's `origin` is `built_from_text`. Claude for Manufacturing's quote-build skill calls such a line path A.